An entry such as `incident-*` won't be accepted at `claude.ai/oncall`, because matching is literal and wildcards aren't supported. `Incident-` breaks the lowercase rule, `-incident` fails because the first character must be a letter or number, and `in` is under the 3-character minimum (the maximum is 79). Only lowercase letters, numbers, hyphens, periods, and underscores are permitted. These are the format rules for the channel-name prefix that Claude Tag on-call (Team and Enterprise plans) uses to join public Slack channels automatically.